Setting `last_updated` to today in `_log.yaml` and applying field changes there comes near the end of logging a matter event, followed only by a confirmation. Before that, a dated entry is appended to `matters/[slug]/history.md`, using the event type, date, summary and log field updates gathered from the user. Everything starts with a check that the slug identifying the matter is present in both the `matters/` folder and `_log.yaml`. Claude follows these steps under the `matter-update` skill of the litigation-legal plugin in anthropics/claude-for-legal.